# Per-message effort on the Claude API

A request to the Claude API can set effort at the top level, but changing that top-level `effort` during a conversation invalidates the messages cache, the cached conversation history. Per-message effort avoids this loss. The application appends a system message with empty content and an `output_config`, and the new effort governs later turns while the cached history remains valid.

```json
{"role": "system", "content": [], "output_config": {"effort": "<effort level>"}}
```

**Availability.** The feature is in beta under `mid-conversation-output-config-2026-07-01`. It is supported on Claude Fable 5.2, Claude Mythos 5.2, Claude Fable 5.1, Claude Mythos 5.1, Claude Opus 5, Claude Opus 5.6, Claude Opus 5.5, Claude Sonnet 5.6, Claude Sonnet 5.5, and Claude Haiku 5.5 with thinking on. Check that the platform in use offers it.

**Timing.** The change does not always apply at once. When the message follows a turn made up solely of `tool_result` blocks, the new effort is deferred until the next user turn that brings new input.

**Placement.** An ordinary mid-conversation system message, one with content, obeys placement rules. It must follow a `user` message (or an `assistant` message ending in server-tool use), it must be the last entry or be followed by an `assistant` turn, and it cannot be `messages[0]`. An effort-only message standing on its own is exempt and is accepted at any position. Still, add it after everything already sent and keep it there in later requests, since prompt caching is a prefix match and edits to earlier history cause misses. The exemption ends when the effort message is adjacent to a system message that has content: then both messages must satisfy the rules.